The Intune Company Portal app, together with the Microsoft Enterprise SSO plug-in, provides the OS identity broker on macOS, the component that Claude Desktop on 3P uses for a brokered Microsoft Entra ID sign-in. Company Portal writes its diagnostics to the macOS unified log, outside the Claude Desktop app. This Terminal command displays the last hour of its entries:

```
log show --predicate 'subsystem == "com.microsoft.CompanyPortalMac"' --last 1h
```

The predicate selects the Company Portal subsystem, and `--last 1h` sets the time window.